**Listing Workspaces with the `anthropic_workspaces` data source**

The Anthropic Terraform provider, installed from the source address `anthropics/anthropic` and currently in public beta, manages an Anthropic organization and its Claude Managed Agents resources as code. One of its data sources, `anthropic_workspaces`, lists an organization's Workspaces. The results arrive in a read-only attribute list called `items`. The data source has five arguments, and none of them is required: `ids`, `include_archived`, `include_default`, `max_items` and `user_profile_ids`.

Two Booleans decide which kinds of Workspace are eligible. `include_archived` sets whether Workspaces that have been archived are part of the response, and `include_default` sets whether the organization's default Workspace is. The Number `max_items` limits how many items are fetched. Leaving it unset, or setting it to 0, fetches all of them.

Two List of String arguments narrow the result further. `ids` keeps only the Workspaces whose IDs appear in the list, which may hold at most 100 entries. It does not override the Booleans: `include_archived` and `include_default` still apply, and any ID that belongs to a Workspace the caller can't list is left out.

`user_profile_ids` keeps only the Workspaces that have one of the listed user profiles attached. User profile IDs take the form `uprof_...`, and the list accepts at most 10 of them. With this filter, `before_id` isn't accepted, and paging goes forward with `after_id`.

For both `ids` and `user_profile_ids`, an empty list matches nothing. An empty list therefore differs from a `max_items` of 0, which removes the cap and fetches every item.